**The conference planner that sees a different picture each time**

An event-planning app pulls in venue details one way on its chat screen and another way in its itinerary builder. The developer wants the AI to reach outside resources uniformly and to work from consistent context from one interaction to the next.

Both goals match what the Model Context Protocol (MCP) is for. MCP is an open protocol that standardizes how applications provide context to language models. It allows AI systems to access external resources in a standardized manner and to maintain consistent context across interactions.

On the Claude API, the way in is the MCP connector, which is available in beta. It integrates MCP-compatible tools and services by letting API users connect to MCP servers directly from the Messages API, with no MCP client to write, and it supports features such as tool calling.